**A pairing conversation: starting a first session with Claude Managed Agents in Java**

*Ravi is new to the Anthropic Java SDK, and Mei has used its beta Managed Agents API before.*

**Ravi:** I have `AnthropicOkHttpClient.fromEnv()` in place, but `ANTHROPIC_API_KEY` isn't set on this laptop. Am I blocked?

**Mei:** Not necessarily. That method accepts any of three credentials from the environment. Besides `ANTHROPIC_API_KEY`, it can resolve `ANTHROPIC_AUTH_TOKEN` or a profile made by `ant auth login`.

**Ravi:** I logged in with `ant` yesterday, so the profile is there. Next I'll call `client.beta().sessions().create`.

**Mei:** Which agent will the session use?

**Ravi:** I don't have one yet. I thought the session came first.

**Mei:** It's the reverse. A session requires an existing agent, so the agent has to be created before anything else. From Java, that means `client.beta().agents().create()`.

**Ravi:** And once I hold the `agent` object, how does the session learn about it?

**Mei:** You have two options when building the session request. One is the bare ID:

```java
.agent(agent.id())
```

The second is a typed value, produced by `BetaManagedAgentsAgentParams.builder()...build()`.

**Ravi:** Tomorrow I'll want another session. Do I make a fresh agent then?

**Mei:** No, agents persist. Keep the ID that `client.beta().agents().create` gave you today, and pass it to tomorrow's `client.beta().sessions().create` and to all the ones after it.